Freelance developer Anouk moves between several client codebases in a day. Each time she opens Claude Code in a different one, she wants the settings for that project picked up without typing anything.

The Context Loading pattern does this. It comes from "Common Hook Patterns", a reference in the hook-development skill of the plugin-dev plugin, published in Anthropic's anthropics/claude-plugins-official repository. It loads project-specific context at session start through a hook on the `SessionStart` event. The hook is of type `command`, so it runs a shell command instead of carrying a written prompt, and its matcher is `*`:

```json
{
  "SessionStart": [
    {
      "matcher": "*",
      "hooks": [
        {
          "type": "command",
          "command": "bash ${CLAUDE_PLUGIN_ROOT}/scripts/load-context.sh"
        }
      ]
    }
  ]
}
```

The real work happens in `load-context.sh`, whose path is built from `${CLAUDE_PLUGIN_ROOT}`. The pattern's stated use is automatically detecting and configuring project-specific settings, so Anouk would put her detection logic in that script.